**I thought an API model had just two prices, tokens in and tokens out. Why does Claude Fable 5.2 list five?**

Prompt caching adds three more rates: two for writing to the cache and one for reading from it. Per million tokens, Claude Fable 5.2 charges:

| Token type | Price per million |
| :-- | :-- |
| Input | $8 |
| Output | $40 |
| 5-minute cache write | $10 |
| 1-hour cache write | $16 |
| Cache read | $0.20 |

Both kinds of cache write cost more than ordinary input, and a read costs far less. One million tokens in each of the five categories would total $74.20. The cache read price is specific to the model, so don't reuse the $0.20 figure for other Claude models without checking their rates.